**Rerunning tunnel setup on Helm while the release stays installed**

A failed upgrade of a Claude Enterprise MCP tunnel on Helm is no reason to uninstall: keep the release and repeat the identical `helm upgrade` command. If neither the first install nor an upgrade failed, the release also stays, and you apply the change to it. In that last situation, an install using your own certificate authority (CA) needs one extra flag to run setup, placed after `-f values.yaml`: `--set setup.force=true`.